For a task that is easier to show than to write down, a person can perform it once while their screen, clicks, typing, and voice are captured on video. Claude then drafts a skill, a reusable workflow, and the person reviews the proposal before saving it. This is called recording a skill. It takes Cowork in Claude for Mac and a Pro, Max, Ultra, or Team plan. Free and Enterprise users, Windows users, and people working in chat cannot record.